An Activity Feed with no `anthropic_access` events shows no access to your data by Anthropic personnel, for everything that Access Transparency covers. Two limits apply to that reading of the Compliance API result. An event can arrive up to 2 business days after the access it records, so a recent view may not be listed yet. Also, on Claude Platform, an empty result says nothing about data in customer-owned storage, because there's currently no Access Transparency record for that data.